After a proof of concept ended, Fatima, a cloud administrator, wrote a cleanup script to retire the trial entries she had made for it. She typed `.delete` by habit, and her editor's autocomplete offered nothing by that name on two of the resources.

Those two were federation issuers and federation rules in the Anthropic Python SDK's beta namespace. Neither has a `delete` method, and both provide `archive`:

```python
client.beta.organization.federation.rules.archive(federation_rule_id)
client.beta.organization.federation.issuers.archive(federation_issuer_id)
```

Archiving a rule calls POST /v1/organizations/federation_rules/{federation_rule_id}/archive and returns a `BetaFederationRule`. Archiving an issuer calls POST /v1/organizations/federation_issuers/{federation_issuer_id}/archive and returns a `BetaFederationIssuer`. Each is a POST to a path ending in /archive, not an HTTP DELETE, so anyone reading Fatima's request logs will see POST entries for these steps. Either method needs only the ID of the object being archived.